`/logout` in Claude Code undoes a keyless Console sign-in, the Claude Console login without an API key that v2.1.242 or later supports. The command removes the credential that the sign-in wrote and also revokes it. Keep in mind a side effect of the keyless sign-in itself: Claude Code signs you out of any claude.ai login stored on the machine.